**Questions and answers: where humans fit in Anthropic's Claude on-call system**

Anthropic's Continuous Integration (CI) team uses Claude Tag in Slack as first responder for CI/CD failures. These answers draw on engineer Sachin Malhotra's article of August 18, 2026.

**Is the on-call Claude's first diagnosis always correct?**
No. Malhotra said that even with its tools and context it doesn't always get things right on the first attempt, and that human intuition and experience matter.

**How does an engineer redirect it?**
Claude Tag lets the team troubleshoot in what Malhotra called "multi-player mode." Either side, human or Claude, can steer the investigation or contribute a hypothesis in real time.

**Do corrections ever run the other way?**
They do. Malhotra once drew an assumption from a config file before he had looked at the metrics. Claude recorded the episode in lessons.md, its running log of resolved incidents, and the entry became Malhotra's favorite: "query the data first, then theorize. Config tells you what could go wrong; metrics tell you what did."

**Did human review loosen as code volume grew?**
Malhotra reported that Anthropic's software engineers shipped, on average, 8x as much code per quarter as they did from 2021 to 2025, while the quality bar was kept high. Each PR has a named human owner, each change needs approval to merge, and each change goes through the same set of CI gates.

**Who has to act to set up a similar agent?**
The organization needs a Claude Team or Claude Enterprise plan. Its owner adds Claude to the on-call Slack channel via Claude Tag, helps connect it to the appropriate connectors and GitHub repo, and sets up Claude Code Remote. The team then adds Claude to its incident channel with instructions to monitor for incidents and immediately triage.